Switching workspaces under Workload Identity Federation on Claude Platform takes a fresh token exchange at `POST /v1/oauth/token`. Suppose a workload using the Anthropic SDK holds a token for one workspace and now needs to work in a second. The token it holds was scoped when it was minted, so the workload must obtain another one for the second workspace. The environment variable naming the workspace that an exchange scopes its token to is `ANTHROPIC_WORKSPACE_ID`.